While comparing two plugins from the official marketplace in Claude Code, a student named Ravi notices that one line in the first plugin's details stands out visually, while the same line for the second plugin looks ordinary. He wonders whether the first plugin has an error.

What he is seeing is a size signal. In `/plugin`, selecting an official marketplace plugin from the marketplace's list opens a details pane with a **Context cost** section, containing an `Every turn:` line and a `When invoked:` line. The `Every turn:` line appears highlighted when the plugin's always-on figure is 2,000 tokens or more. Always-on means the tokens added to every session where the plugin is enabled, whether or not anything runs. So the first plugin is at or above 2,000 tokens and the second is below. Plugins in your own marketplace don't show this section.